**Forum answer: "My batch is half finished and I want it gone. Can I just delete it?"**

*Question.* I sent a large batch of summarization requests to Claude through the Message Batches API, then noticed that I had pointed the job at last quarter's dataset. The batch is still running. What removes it?

*Answer.* Two steps, in a fixed order. A message batch (a group of Messages API requests submitted together and processed asynchronously) cannot be deleted while it is in progress. Cancel it first. Cancellation might not take effect immediately, so keep polling the batch's status before you move on. Then send the delete request with your batch's ID in the path:

```
DELETE /v1/messages/batches/{batch_id}
```

A batch that has already finished processing needs no cancel step. You can call the same `DELETE` endpoint at whatever moment suits you, whether that is a minute after you download the results or two weeks later. Editing the running batch is not an option, because a submitted batch cannot be modified. The corrected dataset goes into a new batch.

*Follow-up.* What is being stored in the meantime, and what happens if I never delete it?

*Answer.* The service holds both halves of the exchange: the requests you submitted and the responses Claude generated. That storage comes with the asynchronous design. Nothing is handed back at the moment you submit, so the inputs and outputs have to stay on the server until the batch completes and you retrieve the results. Without a delete call, the data is kept for up to 29 days. The count begins when the batch was created (`created_at`), not when processing ended (`ended_at`).